# How to prepare and first deploy the Vercel self-hosted sandbox demo

These steps take the Vercel self-hosted sandbox demo in Anthropic's claude-quickstarts repository from an empty machine to a first production deploy.

**1. Install the tools.** You need Node 20+, `jq`, the `ant` CLI at version 2.0 or later, and the Vercel CLI (`npm i -g vercel`). Authenticate by running `ant auth login` once, or export `ANTHROPIC_API_KEY` in your shell.

**2. Create the environment and the agent.** Work from `managed-agents/self-hosted-sandboxes/webhook-demo/`:

```sh
ant apply .
jq -r '.resources["./environments/webhook-demo.yaml"].id' claude-lock.json
```

`ant apply` takes the agent definition from `agents/webhook-demo.md` and the self-hosted environment from `environments/webhook-demo.yaml`. It displays a plan, waits for your approval, creates both resources, and writes their IDs to `claude-lock.json`. The lockfile is keyed by the file that declares each resource, which is why the `jq` query names the YAML path to get the `env_...` ID. Five webhook-started providers share this directory, so one run covers whichever of them you deploy.

**3. Mint an environment key.** In the Console, open Environments, choose the new environment, and go to Keys.

**4. Deploy the function.**

```sh
cd vercel
npm install
vercel link
vercel env add ANTHROPIC_ENVIRONMENT_ID
vercel env add ANTHROPIC_ENVIRONMENT_KEY
vercel env add ANTHROPIC_WEBHOOK_SECRET
vercel deploy --prod
```

Give `ANTHROPIC_ENVIRONMENT_ID` the `env_...` value from step 2 and `ANTHROPIC_ENVIRONMENT_KEY` the key from step 3. Any placeholder will do for `ANTHROPIC_WEBHOOK_SECRET` at this stage, since the real secret is issued when the webhook is registered. The deploy command prints the project's address in the form `https://<project>.vercel.app`.